**Paying for and managing an app-purchased Claude subscription**

People who bought a subscription to one of Anthropic's consumer services through an app, Claude Pro for instance, received clearer terms on payment and subscription management in 2024. That clarification applied to the case where the purchase was made via an app. It arrived in the revised Consumer Terms of Service, whose changes came into force on May 1, 2024.